**Q: How do I let developers use SSH in Claude Desktop's Code tab on our third-party deployment? And is an empty list the same as leaving the setting out?**

Use `sshHostAllowlist`, a beta key that Claude Desktop v1.40609.0 (2026-08-27) added for third-party (3P) deployments. Listing the hosts users may connect to turns on SSH remote sessions. This allows any host:

```json
{ "sshHostAllowlist": ["*"] }
```

Empty and unset differ. Unset keeps SSH sessions off unless a Claude Code managed-settings file on the device already allows hosts. An explicit `[]` keeps them off even then, provided the configuration is admin-delivered, meaning through device management or trusted remote delivery. On a self-configured install, the device's allowlist still applies despite the `[]`.